An administrator's pause on a self-hosted Claude Managed Agents server can, with the built-in roles, be lifted only by an administrator. The server API key counts as an administrator, so a pause sent with that key falls under this rule. Ownership can also change hands: when an administrator pauses an agent that a non-administrator had already paused, the pause becomes the administrator's.